**Exit code 1 and no claims when decoding a session token**

An exit code of 1, an explanation on stderr and no claims in the output mean one of two things in a Claude Code self-hosted environment (Team and Enterprise plans, public beta). Either the verification keys couldn't be fetched from the JWKS endpoint, or the token failed verification. That is how `self-hosted-runner decode-token` reports failure. For looking at a token offline, when the endpoint can't be reached, and for no other case, there is `--no-verify`.

```bash
"$CLAUDE_RUNNER_CLAUDE_BIN" self-hosted-runner decode-token || exit 1
```